The owner of a second-hand vinyl marketplace asks her Go developer to spend less on the feature that tidies up sellers' record descriptions, which currently runs on Claude Opus 5.6. His first idea is to dig out a model name from an old project.

For a cheaper tier, Claude API Go code should stay within the current generation of models. The two ids for that are `"claude-sonnet-5-6"` and `"claude-haiku-5-5"`. Either one replaces `"claude-opus-5-6"` in the `Model` field:

```go
response, err := client.Messages.New(context.Background(), anthropic.MessageNewParams{
    Model:     "claude-sonnet-5-6", // or "claude-haiku-5-5"
    MaxTokens: 16000,
    Messages: []anthropic.MessageParam{
        anthropic.NewUserMessage(anthropic.NewTextBlock("Tidy this listing: jazz LP, sleeve worn, plays clean.")),
    },
})
```

He does not need a typed `anthropic.ModelClaude*` constant for either model. Those constants lag model launches, whereas the plain string id works on every version of the Go SDK.